**Q: In my Python MCP token verifier I catch every PyJWT error and return `None`. Simple and safe, surely?**

One error deserves separate treatment. `jwt.PyJWKClientConnectionError` means the JWKS endpoint, where the authorization server publishes its keys, couldn't be reached. That is an outage, and it says nothing about whether the token is bad. The Python example in the Model Context Protocol (MCP) authorization guide therefore re-raises it, and returns `None` for any other `jwt.PyJWTError`:

```python
try:
    ...  # look up the signing key, then call jwt.decode
except jwt.PyJWKClientConnectionError:
    raise
except jwt.PyJWTError:
    return None
```

In the MCP Python SDK, `None` from `verify_token` produces a `401` challenge. Swallowing the connection error as well would answer a key-server outage as though the client had sent an invalid token.